An environment worker in Claude Managed Agents is a process on your own infrastructure that claims queued sessions from a `self_hosted` environment and runs their tool calls. When you deploy one for self-hosted sandboxes (beta), you choose a deployment pattern: it can run as an always-on worker, or workers can be triggered from webhooks. A session stays queued until some worker claims it.